**Two reasons an EFS transcript has no system prompt**

A transcript missing the platform's system prompt and tool definitions under Enterprise Frontier Safeguards (EFS) on Amazon Bedrock points to where the S3 bucket sits. If the end customer holds the bucket, the omission is expected, and any user content placed in the system prompt stays invisible to that customer's reviewers, so it should not be put there. If the platform holds the bucket, the omission can occur when the bucket is outside the AWS account that makes the requests, which is why that account is the one to use.